**shouldOverrideUrlLoading and multi-window callbacks in the Zoom plugin**

`shouldOverrideUrlLoading` is what the Zoom plugin's Android virtual-agent guidance names for applying a link policy, that is, the rule on whether a URL opens in-app or in the system browser. The same guidance assigns a second mechanism, multi-window callbacks, to links marked `target="_blank"`. These two recommendations make up the "URL Governance" pattern in `js-bridge-patterns.md`, an Android example file of the partner-built Zoom plugin in Anthropic's knowledge-work-plugins repository.